**Parallel Claude Code Instances and the Role of Git Worktrees**

A single Claude Code session works through tasks one after another. Claude is lightweight, so it is easy to start several copies of Claude Code and give each a different assignment. One might add logging, another might add support for .pptx files, and a third might investigate a failing test. All three make progress at the same time, and the effect resembles having a team of virtual software engineers on the project.

The main problem appears when those instances share one project directory. No instance is aware of what the others are doing, so two of them may modify the same file at the same moment. The result can be conflicting or invalid code.

Isolation removes the problem. Every instance receives a separate workspace that holds its own copy of the project. It makes its changes there, apart from the others, and those changes are later merged back into the main project.

Git worktrees supply these workspaces. A worktree extends Git's branching functionality by placing a complete copy of the project in a separate directory on your machine. A project that Git already manages can use worktrees immediately.

Each worktree corresponds to its own branch. For example, branch `feature_a` can live in one folder and branch `feature_b` in another, and both folders contain the same starting files:

```
Folder One (feature_a)     Folder Two (feature_b)
  main.py                    main.py
  tools/document.py          tools/document.py
  tools/math.py              tools/math.py
```

A separate Claude Code instance runs in each folder, in total isolation. If both instances edit `main.py`, they are editing two different copies of the file.